A physicist leading a quantum computing group has a backlog of circuits to improve and one specialist who spends months on each. Her students also lose days checking simulations against theory and redrawing plots for papers.

Anthropic's page for the Claude Team plan for scientists speaks to both bottlenecks. It says Claude rewrites fault-tolerant quantum circuits and verifies the changes, so that work which used to take specialists months per circuit can run largely on its own. Under testing hypotheses computationally, it lists running numerical experiments, comparing results against theoretical predictions, and generating publication-ready figures in a fraction of the time it used to take. These are Anthropic's descriptions. To try them at promotional pricing, she would apply as principal investigator by confirming her institutional affiliation and briefly describing her research.